**Telling directly created RBAC Groups from provisioned ones**

An RBAC (role-based access control) Group in an Anthropic organization is either provisioned by the identity provider or created directly, with the organization's admin settings as one example of direct creation. Anthropic's public beta Terraform provider reports the first origin as `"scim"` and the second as `"direct"`. These two strings are the available values of `source_type`, a read-only attribute of the `anthropic_rbac_group` data source.